"Introduction to Claude Cowork" is a course on Claude Academy, at academy.claude.com. It arranges its lessons in four groups, in this order: "Meet Claude Cowork", "Make Claude Cowork yours", "Use Claude wherever you work" and "Sharing and safety in Claude Cowork". After those four groups comes a closing section titled "Check your understanding", which holds the course quiz, "Quiz on Claude Cowork".